A platform engineer maintains one chatbot that must connect to several in-house tool servers, and he is unsure whether they all start a session the same way. He considered writing his own detection code. The Python SDK for the Model Context Protocol (MCP), version 2.4.0 or higher as used in the client tutorial (docs version 2026-07-28), handles this through the `mode` argument of `Client`, the object that connects to a server. With `mode="auto"`, the client probes `server/discover` and falls back to the 2025-11-25 handshake.

```python
Client(
    server_params,
    mode="auto",
    client_info=Implementation(name="mcp-client-python", version="1.0.0"),
)
```

In this call, `server_params` is the `StdioServerParameters` that describes the server command. Since `"auto"` is the SDK's default, the tutorial is only spelling out the setting that would apply anyway.